A chief financial officer asks her technology counterpart whether the companies doing best with AI coding tools are the ones that took people out of the process. Anthropic addressed this in "Eight trends defining how software gets built in 2026," published January 21, 2026, and argued the opposite. In its words: "The organizations pulling ahead aren't removing engineers from the loop, they're making engineer expertise count where it matters most." Being in the loop means that engineers stay involved while coding agents, the AI systems that write code, do their work. The same article said that engineers are focusing their own expertise on architecture, system design and strategic decisions. The technology chief can pass this along as Anthropic's argument about what separates the leading organizations.